A developer is building a website generator in which Claude writes whole HTML files through a `write_file` tool. She wants users to watch a long file appear while it is being written. Her app uses the Anthropic Python SDK with a hand-written streaming loop.

Eager input streaming on the Claude API fits: it streams a tool's input as the input is generated. Each user-defined tool opts in with `"eager_input_streaming": True`, placed at the top level of the definition beside `name`, `description` and `input_schema`:

```python
tools = [
    {
        "name": "write_file",
        "description": "Write text to a file at the given path",
        "eager_input_streaming": True,
        "input_schema": {
            "type": "object",
            "properties": {
                "path": {"type": "string"},
                "contents": {"type": "string"},
            },
            "required": ["path", "contents"],
        },
    }
]
```

The large `contents` value now arrives in fragments. The setting has a cost: the server no longer validates the input, so her code must check the parsed arguments before writing anything.